Sending custom metric data into Datadog does not require an application key; the API key in `DD-API-KEY` is enough. The payload is a JSON object with a `series` list, where each item has `metric`, `points` (pairs of the form `[ts,val]`), `type` (for example `"gauge"`) and `tags`. According to the endpoint reference of the datadog-api skill in Anthropic's claude-tag-plugins repository, this submission goes to `POST /api/v1/series`.